**Why `/context` can read higher than the Claude Code status line**

A gap between the context figure in Claude Code's status line and the output of `/context` comes from how each is counted. `/context` includes an estimate for messages added after the most recent API response, whereas the bar at the bottom of the interface uses only the counts that response returned. The gap can last until the next response. Scripts that want the simplest accurate measure of context state should read the `used_percentage` field.